A logistics startup has a house rule that production code may call only generally available APIs. Tomasz, its backend lead, had shelved a Ruby feature that uploads shipping manifests for Claude and packages reusable instructions for it, since both parts were still in beta when he last looked.

Version 1.64.0 of the Anthropic Ruby SDK, released on 2026-08-19, removed that obstacle: it made the Files API and the Skills API generally available. In the Ruby SDK the non-beta resources are `client.files` and `client.skills`, while `client.beta.files` and `client.beta.skills` are the beta namespaces. Tomasz should upgrade to 1.64.0 or later and build on the non-beta pair.

That release also added the computer use and browser use toolsets, so 1.64.0 is the minimum version if his team wants either toolset from Ruby.